An office manager at an architecture practice assumed that labeled drawings and emails were kept from Claude automatically once the practice joined the Claude Enterprise plan. He now wants to confirm that, and to find the switch if there is one.

His assumption was wrong. Sensitivity label blocking, which stops Claude on a best-effort basis from reading files and email with the Microsoft Purview labels an organization chooses, is off by default. Being on the Enterprise plan does not activate it. Someone with the Owner role turns it on at this location:

Organization settings > Data and privacy > Blocked sensitivity labels

If the office manager is an Owner, he can go there himself. Otherwise, his next step is to send that path to a colleague who holds the Owner role in the practice's Claude organization.